**Case study: an agency caps spend for two clients on Claude Platform on AWS**

Luca's agency builds apps for two clients. Each has its own AWS account and its own organization on Claude Platform on AWS, where Anthropic runs the Claude API and AWS handles access and billing. Each client wants its demo workspace held to $300 a month, well under the monthly spend cap of its usage tier.

For the first client, Luca signed in to the Claude Console with the Admin role and opened `platform.claude.com/spending/spend-limits`. A limit cannot exist without an email recipient. He could have added one in **Email recipients** under **Organization limit**, which serves both organization and workspace limits. He chose a recipient under **Workspace limits** instead, which is enough for a workspace limit. With the demo workspace selected in the dropdown menu, he clicked **Set limit** next to **Monthly spend limit**. Later changes use **Adjust limit**.

Moving to the second client took a fresh sign-in. A Console session on this platform cannot switch organizations, so Luca signed out and reauthenticated through the AWS Console with the IAM role for the second client's AWS account. There he listed only an organization recipient.

He then told both clients what to expect:

- At the limit, measured in US dollars at list prices, requests fail with HTTP 400 until someone raises or removes it, or until 00:00 UTC on the first of the next month.
- The bill may exceed $300. Spend can take about 2 hours to catch up with usage, and any overshoot is charged.
- The first client's notice goes to its workspace recipient. The second client's falls back to the organization's recipients. In both cases the AWS Marketplace sign-up address is also emailed.